Screenshots supplied by the builder agent are something the evaluator subagent has to take on trust. Giving it a browser removes that dependence, since it can then open the running app directly. In anthropics/cwc-long-running-agents this is done by extending the `tools:` entry of `agents/evaluator.md` with either Claude in Chrome or `@playwright/mcp`. The README's name for the pattern is "Browser-verified evaluator."